A portfolio saved to an advisor's library in an analytics platform like BlackRock Advisor Center cannot be removed by the plugin that put it there, because that plugin has no delete tool. The write therefore waits for the advisor's agreement, as every other write in the plugin does. A single yes covers the whole conversation: subsequent saves proceed unasked, although each is still named in the message that closes the run. This ask-once rule is part of `/pre-meeting`, the client review preparation skill in Anthropic's Claude for Financial Advisors plugin.